"Just pick whichever is cheapest," says the product lead of a concert ticketing site. The developer, who is adding meaning-based event search to feed Claude's answers, wants to lay out the options first.

Event blurbs are ordinary text, so a general-purpose embedding model fits. An embedding is a numerical vector used to measure semantic similarity. Anthropic does not provide such a model, and Voyage AI, a third-party provider, recommends three for general use:

- `voyage-4-lite` has the lowest latency and cost, which matches the lead's request.
- `voyage-4-large` gives the best quality.
- `voyage-4` offers balanced performance.

All three have a 32,000 context length and return 1024 dimensions by default. The choice appears in the `model` argument of the `voyageai` Python package:

```python
import voyageai

vo = voyageai.Client()
events = ["Open-air jazz evening by the harbour"]
embds = vo.embed(events, model="voyage-4-lite", input_type="document").embeddings
```